**After a dreaming session finishes, do my agents pick up the consolidated memories automatically through the store they already use?**

No. A dreaming session in Claude Managed Agents consolidates the fragmented content of a memory store (beta), but it puts the result in a new, separate output store. The store your agents already use is left unmodified, so sessions attached to it keep seeing the fragmented content.

Two steps remain for you:

1. Switch your sessions over to the output store.
2. Archive or delete the original store.

Choose the second step with care. Archiving makes the original read-only, blocks attaching it to new sessions, and can't be undone. Deleting removes the store permanently, including all of its memories and versions.